Suppose an agent in Claude Managed Agents calls a custom tool that the application runs itself. The session pauses until the application sends back a `user.custom_tool_result`. Similar temporary pauses happen when a tool call needs a `user.tool_confirmation` and in the gaps between tools executing in parallel. Each of these pauses can appear on the stream as `session.status_idle`, even though work remains. An application that exits its loop whenever it sees that event type quits in the middle of the turn, so the event name alone is the wrong exit condition.